Lena changed how headings and overviews are formatted in her search function, reran her answer tests, and found that the prompts never reflected her edits.

She had copied Level 2 (summary indexing) of the Claude Cookbook RAG (retrieval augmented generation) guide, published July 2, 2024. As written, the Python function `answer_query_level_two(query, db)` builds its context with a different function, `retrieve_base`, rather than `retrieve_level_two`, the one that formats heading, text and summary:

```python
documents, context = retrieve_base(query, db)
```

It puts the query and context into `prompt` and generates the answer with the Anthropic Python SDK:

```python
response = client.messages.create(
    model="claude-haiku-5-5",
    max_tokens=2500,
    messages=[{"role": "user", "content": prompt}],
)
```

To route her edits into the prompt, Lena can change the first line to `documents, context = retrieve_level_two(query, db)`, since that function also returns results and a context string.